The Patsnap IP Plugin, made by Patsnap, carries the "Verified" developer tier in the Claude plugin marketplace. That tier concerns who the developer is: Verified plugins come from developers whose identity Anthropic has verified. The marketplace files this patent search and IP intelligence plugin under three categories, which are Legal, Law and Reference docs.